**Admin API: managing admins (January 7, 2027)**

The Admin API on Claude Platform gained a capability on January 7, 2027: it can now manage admins. The capability applies to most Claude Console organizations, which means it does not extend to every one of them. The update is titled "Manage admins with the Admin API."